**If I leave out a number when running the Apollo plugin's sequence-load skill, it adds 10 people, right? And how does it tell which words are the sequence name?**

Yes, the default volume is 10 contacts when you don't specify how many to add. For the name of the Apollo.io outreach sequence, the `sequence-load` skill reads the text that follows "to", "into" or "→" in your input. Take this sample command:

```
/apollo:sequence-load directors of engineering, 500+ employees, US → Demo Follow-up
```

The text after the arrow, "Demo Follow-up", is the sequence name, and since no volume is given, the default of 10 applies.